`footerLinksRegexes`, a Claude Code setting for user or managed settings files, turns regex matches in turn output into clickable badges in the footer below the input box. The number on screen is bounded: at most 5 badges render. When newer matches arrive beyond that limit, they displace the oldest badge. Running `/clear` removes the badges.